**Briefing: Anthropic's financial services guide to building autonomous AI agents**

**Purpose.** Anthropic's financial services guide to building autonomous AI agents, published on claude.com, sets out to demonstrate how to build AI agents that are secure and scalable. Its intended readers are financial institutions that want to move past AI experiments and reach production-scale deployments. Those deployments have to meet the compliance, security and performance standards that the institution requires.

**Technology.** The approach rests on two components. The first is Claude, which the guide describes as "Anthropic's family of state-of-the-art foundational models designed for safety and reliability." The second is Amazon Bedrock, whose fully managed generative AI infrastructure is the means of deployment. Agents are built using Claude and deployed through Amazon Bedrock.

**Contents.** The executive summary, which is Chapter 01, lists four things that readers will learn:

1. How financial services organizations use autonomous AI agents for fraud detection, customer service and more.
2. Step-by-step blueprints for building agents with Claude in Amazon Bedrock. These agents are meant to work within an institution's existing systems.
3. Realistic timelines and team structures, which the guide says are based on what actually works.
4. Stories from two organizations, Verisk and NBIM, which the guide presents as showing real results.

**How the parts fit.** The first item deals with what agents are used for, and the second with how they are built. Schedule and staffing come under the third item, while the fourth supplies accounts from named organizations. Only the blueprints item names the technology directly, and it names the same pairing of Claude and Amazon Bedrock that the guide gives as its basis.